**Q: Where do action buttons get attached to a chat message in the Claude Agent SDK email-agent demo, and what fires on click?**

That happens in `MessageRenderer`, at `client/components/MessageRenderer.tsx` in the demo's Actions Specification (v2). It renders the message content first. Below it, it renders one `ActionButton` for each entry in `message.actions`, using `action.instanceId` as the key. The buttons appear only when `message.actions && message.actions.length > 0`, so a missing or empty array produces none.

Each button's `onExecute` prop receives this handler, which uses `sendMessage` from `useWebSocket()`:

```typescript
const { sendMessage } = useWebSocket();

const handleActionExecute = (instanceId: string) => {
  sendMessage({
    type: "execute_action",
    instanceId,
    sessionId: message.sessionId
  });
};
```

The `sessionId` is taken from the message that contains the button.